To save a network round trip, the author of a call-center transcript tagger fetches one Okta token when the Python worker boots, keeps it in a global variable and returns it forever. The worker stays up for days.

That shortcut conflicts with how Workload Identity Federation operates on Claude Platform. The Okta JWT is traded for a short-lived Anthropic access token. Where the SDK's identity token option takes a token provider, as Python's `identity_token_provider` does, the SDK calls the provider each time the Anthropic token approaches expiry. The provider should answer each call with a fresh token rather than one cached indefinitely.

The fix is to drop the global variable and pass the function that contacts Okta's `/v1/token` endpoint: `identity_token_provider=fetch_okta_token` inside `WorkloadIdentityCredentials(...)`. Every call from the SDK then triggers a new request to Okta.